The director of a small theatre must decide whether to keep running weekday matinees next season. She has ticket data and a blank report, but no settled idea of which figures matter or how to arrange them on the page.

Her need is planning, which comes ahead of any chart. In the Claude marketplace, the plugin Data Studio Skills - Automations.app offers `data-studio-dashboard-brief` for this stage. The skill does three things: it plans a Data Studio or Looker Studio dashboard (Looker Studio is the former name of Google Data Studio), it chooses KPIs, meaning key performance indicators, and it specifies a report layout. All of this is done for a real business decision, and the matinee question is one. She adds the plugin using "Add to Claude" and brings that decision to the skill as the dashboard's purpose.